The prompt audit, Step 1 of an eval-driven cost-reduction search for a Claude-powered app, is a review that identifies what is wrong with a prompt. Its output is a diagnosis of defects, not a price for them. How much those defects cost can be learned only by measurement. For that reason the search does not start from the assumption that the prompt is where the app's spending comes from, even when the audit finds obvious problems.